**Q: Am I right that the Power BI Skills - Automations.app plugin has a skill that deals with RangeStart and RangeEnd filters?**

Correct. In the Power BI Skills - Automations.app plugin, listed in the Claude marketplace, RangeStart and RangeEnd filters belong to the `power-bi-incremental-refresh` skill. The listing describes it as a planning skill for Power BI with three subjects: incremental refresh policies, RangeStart and RangeEnd filters, and partition validation. Its exact description reads, "Plan incremental refresh policies, RangeStart and RangeEnd filters, and partition validation for Power BI." Someone designing an incremental refresh policy would use this one. Diagnosing a refresh that has failed is listed under a separate skill in the same plugin, `power-bi-refresh-triage`.